# `is a network path, which cannot be added as a working directory`

This text comes from a Claude Code configuration warning. It appears when the location you tried to add as a working directory is a network path, and it means Claude Code refused to add it. The restriction is on the kind of path: a network path cannot be added as a working directory. The message applies across the CLI, the Desktop app and cloud sessions.